**Simple and complex work in Claude Duet: a comparison**

Claude Duet is a proactive agent for work from Anthropic, offered as a standalone app and running on Claude Opus 5.5 by default. According to Anthropic's December 10, 2026 announcement, it can help with goals big and small, and the two ends of that range differ in what they can draw from a subscription.

| | Simpler work | More complex work |
|---|---|---|
| Anthropic's examples | Administrative tasks such as managing a calendar | Building dashboards, creating financial or sales forecasts, prototyping web apps |
| Which limits apply | The same plan limits as Claude and Claude Code | The same plan limits as Claude and Claude Code |
| Usage note | None given | A task like building a financial model can use more than a typical conversation |

The second row is identical in both columns because all work done with Claude Duet uses the limits that already govern Claude and Claude Code in a user's plan. The difference lies in the third row. Anthropic says that complex tasks "can use more than a typical conversation," which describes a possibility and attaches no figure to it.

Tasks also differ in who starts them. A user can hand over an objective in conversation, such as a sales forecast or a web app prototype. Other work begins with the agent. Claude Duet keeps track of what a user has committed to, so if someone promised a manager an update, it can prepare a draft unprompted and leave it for that person to review.